Drivers using a Claude-powered delivery-dispatch assistant complain that they wait at the curb while the answer finishes streaming. The team's optimization backlog ranks reply-length work near the bottom, filed as a minor cost item.

It should move up. Output tokens are a latency lever as well as a cost lever, because streamed tokens are directly perceived latency. In latency-bound products like this one, output-token prompting (wording the prompt so Claude produces fewer output tokens) rises in priority.

One customer self-reported cutting output tokens by about 11% with quality flat or up. That figure is a practitioner report, not a benchmark measurement, so the team should measure its own result on its eval. If the method is a cap on reply length, the shorter replies are a quality tradeoff, and the median reply-length change should be reported with the gain.